Two tickets land on the same morning for a sheet-music cataloging tool built on the Claude API. One user can't open something saved earlier, and another can't submit a huge scanned score.

The first log shows 404 `not_found_error`, meaning the requested resource wasn't found. Both parts of the request URL need checking: the endpoint path and any resource IDs in it.

The second shows 413 `request_too_large`: the request holds more bytes than its endpoint allows. On the first-party Claude API, the maximums are:

| Endpoint type | Maximum request size |
| --- | --- |
| Messages API | 128 MB |
| Token Counting API | 128 MB |
| Batch API | 256 MB |
| Files API | 500 MB |

Cloudflare returns that 413 before the request reaches the API servers. The tool has to bring the request under the limit of the endpoint that it calls.